Earlier iterations of a Blender project often leave objects, collections and materials with default or misleading names. A prompt for fixing this reads: "Look at the open scene and rename the data blocks so each name matches what it contains." Claude can be told to flag names that mislead as well. It carries out the renaming from Claude Desktop through the Blender connector.